Database Logging is an external-integration example in the advanced reference of the hook-development skill, part of the plugin-dev plugin for Claude Code. The script captures the hook input and runs `psql "$DATABASE_URL" -c` to insert two values into the table `hook_logs (event, data)`: the event name 'PreToolUse' and the raw input. Error output from `psql` is discarded with `2>/dev/null`, and the script exits 0.

```bash
#!/bin/bash
input=$(cat)

# Log to database
psql "$DATABASE_URL" -c "INSERT INTO hook_logs (event, data) VALUES ('PreToolUse', '$input')" \
  2>/dev/null

exit 0
```